An administrator running Claude Desktop on third-party (3P) may be told by a setup guide to deploy a key or an environment variable to a particular device, SSH host, or Windows Subsystem for Linux (WSL) distribution. When the guide directs that value to Claude Code's own administrator policy, it does not go into the Claude Desktop configuration, because the two are separate. The policy that receives it is called Claude Code managed settings, and the value is deployed on the machine that the guide identifies.